Another service could present your workload's token to Anthropic if the token names that service's audience next to Anthropic's. For this reason, an Idira Secure Workload Access (SWA) workload should request a JWT-SVID (identity token) for `https://api.anthropic.com` and nothing more when it federates to the Claude API. In Python, note the curly braces, which build a set of strings around the one URL:

```python
from spiffe import JwtSource

svid = JwtSource().fetch_svid(audience={"https://api.anthropic.com"})
```

The setting shown is the `audience` argument of `fetch_svid` in the third-party `spiffe` library.